Lena runs a custom agent named `reviewer` across many branches, next to a dozen unrelated sessions. Before a meeting she has five minutes and wants only the review jobs that are held up by a question for her.

Filters in Claude Code's agent view can be stacked. In this research-preview screen, opened with `claude agents`, she starts the dispatch input at the bottom with `a:` (agent), `s:` (state), `n:` (name or first prompt, v2.1.287 or later) or `o:` (result), then adds more filters separated by spaces:

```
s:blocked a:reviewer
```

The list shows sessions matching all of the filters, here the `reviewer` sessions waiting on her. While a filter is active, groups she collapsed expand to show their matches and a match is already selected, so `Enter` opens it. Clearing the input removes the filter, and those groups collapse again.